Channels and connectors that never touch protected health information (PHI) were where several healthcare organizations put Claude to work in Slack, according to an Anthropic article of September 14, 2026. At that date, Anthropic's Business Associate Agreement (BAA) did not yet extend to the Slack product that they were using. That product, then in beta, is Claude Tag, which adds Claude to Slack as a teammate.